A pottery studio's web developer will eventually generate glaze descriptions. Today she only wants proof that her new Azure setup answers, in as few lines of Python as possible.

For Claude in Microsoft Foundry, the Python SDK (`pip install -U "anthropic"`) provides the `AnthropicFoundry` client. With the deployment's API key stored in `ANTHROPIC_FOUNDRY_API_KEY`, this calls Claude Opus 5.6:

```python
import os
from anthropic import AnthropicFoundry

client = AnthropicFoundry(
    api_key=os.environ.get("ANTHROPIC_FOUNDRY_API_KEY"),
    resource="example-resource",
)

message = client.messages.create(
    model="claude-opus-5-6",
    max_tokens=1024,
    messages=[{"role": "user", "content": "Hello!"}],
)
print(message.content)
```

She makes up to two edits. `example-resource` becomes her own Foundry resource name. The `model` value stays `claude-opus-5-6` if the deployment kept its default name, and otherwise becomes the custom deployment name. The reply is in `message.content`.